Farah's team is planning an in-house system for testing the prompts they send to Claude. Her draft schedule gives a single afternoon to "the part that scores the answers", and she asks whether the overall design is sound enough to build on.

The design can follow the five-step prompt evaluation workflow: draft a prompt, create an evaluation dataset, feed the prompts through Claude, feed the responses through a grader, then change the prompt and repeat. That workflow provides a solid foundation for building one's own evaluation system. The caution concerns the scoring part, called the grader, which assigns each question-answer pair a quality score, typically 1-10. There is complexity in implementing an effective grader, so Farah should not treat it as a trivial task in her schedule, even though the surrounding workflow gives her a reliable framework.